A tech lead, Ingrid, likes the idea of an agent tending her team's pull requests but has one worry. A senior reviewer often writes terse notes like "this should probably live somewhere else," and she doesn't want a module rebuilt on a guess about what he meant.

Claude Code's auto-fix, which watches a pull request and responds to CI failures and review comments, treats such comments differently from clear-cut ones. If a reviewer's comment could be interpreted in multiple ways, or if it involves something architecturally significant, Claude asks before acting. Ingrid gets to settle what the reviewer intended first.

Noise is handled quietly as well. When a GitHub event is a duplicate, or when it calls for no change, Claude notes it in the session and moves on, so the session still shows that the event arrived.